**How `/diff` reaches files, settings and the store**

For access to the file system, the plugin behind Claude Code's `/diff` pane relies on three calls: `fs.stat`, `fs.read` and `fs.list`. Settings are reached through one call, `settings.read`, and the store through a pair, `store.get` and `store.set`. All six are made on `$`, the object that a mod's hooks receive, by the `diff` mod, whose hooks module is `hooks/register.ts`.